**What ends up in the row without a project?**

*Finance asked me to explain the spend that has no project ID. I grouped by project and project tag in the Usage and Cost Analytics API. What's in there?*

In that beta report (header `analytics-usage-cost-2026-08-24`), the row's contents include:

* Usage outside any project, even when its chat or session has a tag.
* Usage from products that don't record a project.
* Most usage dating from before reporting by project became available to your organization.
* Some usage that had no project assigned at the moment it occurred, although its session has a project.

Part of each claude.ai Research run's cost lands there too, along with some Claude Code or Cowork usage on a person's own computer for projects that they can't open.